**Q: My understanding is that with Meko I can just upload documents and skip building an ingestion pipeline. Is that right?**

Yes, that matches what Meko claims. The Meko plugin in the Claude marketplace lets users upload documents into a hosted knowledge base, and Meko says this removes the need to write complex data pre-processing pipelines. Knowledge base documents are one of the three kinds of shared context that Meko keeps, alongside agent memory and conversations. The plugin's tool list includes `knowledgebase_search`, and the uploaded documents can be shared selectively with teammates, whether those teammates are agents or humans.